**Question:** What was the last point at which Claude Sonnet 3.5 still answered requests? I need the cutoff for an audit of dead model references in our repos.

**Answer:** Use October 28, 2025. Anthropic retired the Claude Sonnet 3.5 models on that day, and from then on all requests to those models returned an error. The retirement followed a deprecation announcement for the same models on August 13, 2025. For your audit, treat any code path that still names a Sonnet 3.5 model as broken and point it at a different model. Keep Claude Sonnet 3.7 in a separate column: on October 28, 2025 it received a deprecation announcement, which was a different event from the Sonnet 3.5 retirement.